A language tutoring app written in Python keeps its exercises, lesson prompts and reading passages on a local Model Context Protocol (MCP) server. The developer has run `pip install "anthropic[mcp]"` on Python 3.10 or later, but he can't work out which module holds the functions that reshape MCP data for Claude.

The Anthropic Python SDK keeps its client-side MCP helpers in `anthropic.lib.tools.mcp`. One statement imports all four:

```python
from anthropic.lib.tools.mcp import (
    async_mcp_tool,
    mcp_message,
    mcp_resource_to_content,
    mcp_resource_to_file,
)
```

Each one handles a different conversion to a Claude API type. He uses `async_mcp_tool` for exercise tools and `mcp_message` for lesson prompt messages. For a reading passage stored as an MCP resource, `mcp_resource_to_content` yields a content block and `mcp_resource_to_file` yields a file object for upload.